Anthropic's dcf-model skill in the financial-services repository makes a structure check mandatory before a discounted cash flow (DCF) model is delivered. The workbook needs Bear, Base and Bull scenario blocks with assumptions across the projection years, and a working case selector whose formulas reference the correct blocks. It has two sheets: DCF, with sensitivity tables at its bottom rather than on a separate sheet, and WACC (weighted average cost of capital). The sensitivity tables must be fully populated with formulas, all hardcoded inputs need cell comments, and major sections need professional borders.